A Claude Tag admin who isn't an Owner can't grant **Full access** in Slack channels with guests, and can't return a scope to **Inherit** either; both need an Owner of the Claude organization. What that admin can select, just as an Owner can, is **Restrict** or **Channel only**. These role limits apply to the setting named **How should Claude work in channels with guests**.